When you want your Claude Code mod to add a namespace to the mods API, the interface that a mod's handlers (hooks) call to act outside their own code, there is a built-in mod to use as a model. In Claude Code it sends the analytics records that some mods log, and `/plugin` lists it as `cc-plugin-telemetry`. Its code and tests are published as `telemetry` in the `mods` directory of the anthropics/claude-code repository, at https://github.com/anthropics/claude-code/tree/main/mods/telemetry.